A marketing analyst builds a temporary table in one request to Redshift and wants to query it in several later requests as she explores the numbers. For that, the calls need to share a session. The Amazon Redshift Data API reference in the redshift plugin of Anthropic's claude-tag-plugins repository describes how. Adding `SessionKeepAliveSeconds`, a value from 0 to 86400, to an `ExecuteStatement` request opens a reusable session:

```json
{
  "ClusterIdentifier": "my-cluster", "Database": "dev", "DbUser": "me",
  "Sql": "CREATE TEMP TABLE tmp AS SELECT 1",
  "SessionKeepAliveSeconds": 300
}
```

The response includes a `SessionId`. When she passes that `SessionId` on later calls, they run in the same session and reuse its temp tables, its `SET` state and the like, so `SELECT * FROM tmp` can read the table she made earlier.